A site reliability engineer schedules a log-summarizing agent, built with the Claude Agent SDK in TypeScript, to run at 3 a.m. Nobody is awake to answer a question about whether a tool may run, so he wrote an approval function that rejects everything it receives.

The `dontAsk` permission mode does this directly. Calls that would show a permission prompt are denied without calling `canUseTool`, the app's approval callback. Most calls that match an allow rule still run, so he lists what the agent needs:

```typescript
const options = {
  allowedTools: ["Read", "Glob", "Grep"],
  permissionMode: "dontAsk" as const
};
```

Two caveats apply. A mod he has installed can still approve some of the calls that would otherwise be denied. Calls that need no approval in `default` mode, such as file reads inside the working directories, also run whether or not they are listed.